# Checklist: moving a nightly build job to async tools

Use this list when a job that calls the Claude Messages API starts using async tools. With async tools, your application answers a slow call at once with a running result (`status: "running"` on the `tool_result`), sends a late result when the work produces one, and declares the wait tool that Claude calls to pause for results.

**1. Take the job out of batch processing.** Async tools aren't available there. Inside a batch, the wait tool or a `status` on a result makes that request finish as `errored`.

**2. Audit `fallbacks`.** For any request with the wait tool, a running result or a late result, server-side fallback requires that each model you list supports async tools. One unsupported entry produces a 400 error. With `fallbacks: "default"`, the API skips unsupported fallback models, and a refusal stands when none remains for its category. Apply the same check to any model that your own code falls back to.

**3. Check the advisor.** The advisor tool is supported, but under those same three conditions its `model` must support async tools, or the request returns a 400 error.

**4. Plan for waits that outlast the prompt cache.** A build that runs longer than the cache's lifetime loses the cache. Before expiry, resend the request that Claude answered with the wait call, changing `max_tokens`. In Python, with that body stored as a dict:

```python
# previous_request: the body that Claude answered with the wait call
keep_alive_body = {**previous_request, "max_tokens": 0}
```

Some requests can't use `max_tokens: 0`, so confirm that yours can before relying on this step.